**Document endpoints of the Zoom Whiteboard API**

Document is the tag in the Zoom Whiteboard API that covers whiteboards themselves. As listed in the Zoom plugin's Whiteboard reference, it has five operations, which list all whiteboards, create one, get one, update its basic information and delete it. Each line below gives the method, the path and the operation ID that names the call.

```
GET    /whiteboards                  ListWhiteboards
POST   /whiteboards                  newWhiteboardCreate
GET    /whiteboards/{whiteboardId}   GetAWhiteboard
PUT    /whiteboards/{whiteboardId}   UpdateAWhiteboardMetadata
DELETE /whiteboards/{whiteboardId}   DeleteAWhiteboard
```